**When the deliverable has to be an actual file**

Sometimes an answer in the chat is not enough because the work must exist in a particular format: a PDF that gets forwarded, a deck for PowerPoint, a spreadsheet that Excel opens. In those cases Claude can produce the file itself. Three options follow for getting at it, namely opening it in the format's own app, opening it in Google Drive, or downloading it. This capability of Claude is called file creation.